**How to review the dependencies of agent infrastructure**

Tool supply chain risks affect MCP servers, API integrations and agent frameworks. Two findings cited in Anthropic's guide "Zero Trust for AI Agents" show what can happen. The PyTorch dependency confusion attack demonstrated how malicious packages can exfiltrate sensitive data, including SSH keys, during installation. Security researchers have also discovered approximately 100 malicious AI models on major platforms, including models that initiate reverse shell connections when loaded. Deliberate attacks are only part of the exposure: most software supply chains are mostly open source, and most open-source projects have no service-level agreement. The guide describes three practices.

1. **Score every dependency.** Evaluate the security health of each dependency that your agent infrastructure loads. OpenSSF Scorecard automatically scores each one on signals like branch protection, fuzzing coverage, signed releases and maintainer activity. It runs in CI and helps identify unmaintained packages.

2. **Question your vendors.** Apply the same expectations to suppliers. Your third-party risk management process should ask them how they are preparing for accelerated exploit timelines and whether they are scanning their own code.

3. **Look for duplicates.** Most large codebases accumulate multiple libraries that do the same job, such as several HTTP clients or several JSON parsers, and each one adds attack surface for no functional gain. Point a frontier model at your lockfile and ask which dependencies overlap and what migration would look like. According to the guide, this one-hour dependency-tree audit often surfaces consolidation worth doing.